Token counting on the Claude API accepts `thinking.block_binding.prefix_mismatch_behavior`, the setting that says what to do with a thinking block whose preceding content changed after Claude produced it. The setting is in beta and needs the same header as in Messages requests: `anthropic-beta: thinking-binding-controls-2026-08-01`. For a model with preserved thinking, this JSON asks for invalid blocks to be dropped:

```json
{
  "thinking": {
    "type": "adaptive",
    "block_binding": {
      "prefix_mismatch_behavior": "drop_block"
    }
  }
}
```